A wedding planner has a client who wants printed items for the event, but neither of them has decided what form they should take. She needs to see what can be ordered and how far each item can be adjusted before she proposes anything.

With the Print.com connector for Claude, published by Print.com BV, she can browse every product available to her Print.com account and open the details of any of them. Those details include the complete set of configuration options for each SKU, the identifier of an individual product. The connector also offers ready-made presets, which Print.com presents as a way to discover what is possible and find the right starting point for a project. Its tools include `list_products`, `get_product_info` and `get_product_presets`.